About 11 hours per week, on communications alone, is the time saving that a group of property managers reported as beta customers of an AI messaging system. Per message, the average saving was 26 seconds, with appropriate tone and context maintained. Both numbers appear in Anthropic's case study of AppFolio and describe the company's Claude-powered Realm-X Messages.